**Our app's Stop button fires `user.interrupt`. What happens if someone presses it while every thread of a Claude Managed Agents session is already paused at the budget?**

Nothing changes. `user.interrupt` is one of the settle events still accepted at the cap, so the call succeeds without an error. When all threads are paused at the session budget, though, the platform ignores it: the session's state stays the same and the interrupt does not appear in the event list. A UI that waits for the interrupt to show up among the session's events would keep waiting. The session remains `idle` with `stop_reason: budget_reached` until you raise the cap or remove the budget.